A science museum's membership office reports that "all tickets reach the right desk eventually," including the ones that bounce twice before landing. The developer of its Claude-based router suspects this way of counting hides the router's mistakes.

Routing accuracy counts more strictly. It measures how often tickets are assigned to the appropriate team or individual on the first try, and it is typically expressed as correctly routed tickets as a percentage of total tickets. A group-booking request that went to the gift shop first does not count, even if it was forwarded later.

Suppose 184 of 200 tickets landed correctly the first time: the accuracy is 92 percent. Industry benchmarks often aim for 90–95 percent, though this can vary with the complexity of the support structure, so the developer weighs how complex the museum's own structure is when fixing a threshold.